**Moving dashes and fading cards in a TRES transaction widget**

Arrows in the widget are dashed lines in constant motion. Outflow and inflow arrows have `stroke-dasharray:8 5` and loop every 1.1s, while the gas arrow has `stroke-dasharray:4 4` and loops every 1.7s. All three run the linear, infinite `flowDash` keyframe, which shifts `stroke-dashoffset` to -40. Cards and sections start at opacity 0, offset by `translateY(14px)`, and appear through `fadeUp .5s ease forwards` with staggered delays. These settings are prescribed by tres-tx-story, a skill of the TRES Finance plugin for Claude Code.